**`MFG_MARGIN_RULES` in the Claude for Manufacturing plugin**

`MFG_MARGIN_RULES` names the JSON shape in which the Claude for Manufacturing `onboarding` skill records a plant's margin rules: a default plus `by_customer` and `by_job_type` overrides. Claude is told to gather the content in plain language with the question "What margin do you usually quote at, and is there any customer or kind of job where it's different?" The skill forbids asking anyone to write JSON.